**Q: Our company has Claude Enterprise. My Claude Science results open as text even on my desktop. Is there a setting someone needs to look at?**

Yes, there is one to check. On a Team or Enterprise plan, when a Claude Science result opens as text, ask an Owner of your organization to confirm that **Artifacts** is on. The setting is in **Organization settings > Artifacts**, at https://claude.ai/admin-settings/artifacts.

It's worth ruling out the other causes too. If the file is over 10 MB, ask Claude for a smaller one. If the result is an animation in your own chat, reload the page.